The block kind `"fallback"` shows where the refusing model's output ends in a Claude API response that used server-side refusal fallbacks (beta `server-side-fallback-2026-07-01`). In the Rust SDK (the `anthropic` crate, in beta), thinking and tool calls located ahead of that block in `message.content` belong to the model that refused. Delete them before calling `tool_uses()` or `add_message()`. The `fallback` block itself stays.

```rust
for block in &message.content {
    if block.kind() == "fallback" {
        // thinking and tool calls before this block must be removed
    }
}
```